**How does Claude help Charm Industrial find places to store carbon underground?**

Charm Industrial stores carbon-rich bio-oil permanently in underground wells, so selecting a site depends on geological data. That data is fragmented across state and county databases. For its geological research, Charm uses Claude to assemble the scattered information and identify potential carbon storage sites. Anthropic's case study on Charm Industrial says this dramatically reduces the time needed for two steps: evaluating new sites and preparing permitting documentation.